Deferred result delivery is how subagent output reaches a Claude Fable 5.1 lead agent in a coding harness that lets the lead keep working. The tool call that starts a subagent returns immediately, so it cannot carry the finished result. Once the result is ready, the harness, which is the code running the agent, passes it to the lead in a later `user` message.